Running tools with no permission prompts is an option in the Claude Agent SDK, though one to use with caution. Even then, not everything goes through unprompted: actions that no permission mode auto-approves remain excluded, and outside a cloud session so do custom tools the application has marked `always_ask`. The permission mode that removes prompts apart from those cases is named `bypassPermissions`.